**Verifying and installing Claude Code on Alpine Linux**

On Alpine Linux, the hash `395759c1f7449ef4cdef305a42e820f3c766d6090d142634ebdb049f113168b6` identifies a correctly downloaded Claude Code signing key. Fetch the key and compute its checksum:

```sh
wget -O /etc/apk/keys/claude-code.rsa.pub \
  https://downloads.claude.ai/keys/claude-code.rsa.pub
sha256sum /etc/apk/keys/claude-code.rsa.pub
```

When the values match, add the `stable` channel with `echo "https://downloads.claude.ai/claude-code/apk/stable" >> /etc/apk/repositories`. The install itself is done by Alpine's package manager, apk, with `apk add bash claude-code`.